An MCP server can add tools after you have configured your agent, and some existing tools may have no policy assigned. To make such tools pause for approval in Claude Managed Agents (beta), put `always_ask` in the MCP toolset's `default_config` (`defaultConfig` in Java and PHP, `DefaultConfig` in C# and Go). Known tools then receive individual policies: `auto`, where the server evaluates each call, or `always_ask` for one that changes data irreversibly outside the sandbox. Those per-tool entries belong in the toolset's `configs` (`Configs` in C# and Go).